**Q: One of our users got asked to log in to Claude Desktop again after several weeks. We use Sign in with Claude Console on 3P. Did something break, or did their API key expire?**

Nothing broke. About a month after a user signs in with Claude Console, Claude Desktop on 3P asks them to sign in again. Until then, the app keeps the sign-in encrypted on the device and renews it as needed.

The app does this without creating an API key, so a current sign-in has no key behind it. The exception is historical: Claude Desktop versions before 3.1623.0 created a personal API key in the Console organization when a user signed in with Claude Console, and the app doesn't delete those keys.